**Telling Claude what a tool returns and where to call it**

Code that processes a tool's output has to know its format. A description such as "Execute a SQL query against the sales database. Returns a list of rows as JSON objects." supplies it, and a supported model such as Claude Opus 5.6 attempts to deserialize the JSON in code. The definition also has a `name` and an `input_schema`. One more field marks the tool for use from code execution on the Claude API:

```json
"allowed_callers": ["code_execution_20260120"]
```

That field enables programmatic tool calling, given code execution tool version `code_execution_20260120` or later. It does not hard-block direct calls at the API level.